**Which package do I import in my MCP App's front-end code? `@modelcontextprotocol/server`?**

No. That package belongs in the server file, where `McpServer` is created. The UI code of an MCP App, written in TypeScript, imports the `App` class from `@modelcontextprotocol/ext-apps`. `App` is the client-side class that handles communication between your UI and the host, the application that displays it. You construct it with an object holding a name and a version:

```typescript
import { App } from "@modelcontextprotocol/ext-apps";

const app = new App({ name: "Get Time App", version: "1.0.0" });
```

Watch the import path. The server-side helpers `registerAppTool` and `registerAppResource` come from `@modelcontextprotocol/ext-apps/server`, while `App` comes from the package root with no suffix. After creating the instance, call `app.connect()` once to establish communication with the host.